**Where does an MCP server declare its extensions?**

*I've shipped several Model Context Protocol servers and now want one to support the UI extension. Do I send a separate message after initialization?*

SEP-2133, the MCP extensions proposal created 2025-01-21, places the declaration in the `initialize` response itself, under `result.capabilities`. The `extensions` map sits beside core capabilities like `tools`, as in this example for protocol version `2025-06-18`:

```json
{
  "jsonrpc": "2.0",
  "id": 1,
  "result": {
    "protocolVersion": "2025-06-18",
    "capabilities": {
      "tools": {},
      "extensions": {
        "io.modelcontextprotocol/ui": {}
      }
    },
    "serverInfo": {
      "name": "ExampleServer",
      "version": "1.0.0"
    }
  }
}
```

The empty object after the extension identifier indicates no settings. This is the design as accepted; the current MCP specification is authoritative for later changes.